**What format do environment and memory store files use in `ant apply`?**

*Is there a new config language to learn here?*

There isn't. With `ant apply` (`ant` CLI 1.30.0 or later), a file contains the request body you would send to the Claude API's create endpoint for that kind of resource. An environment is a YAML file placed in `environments/`, and a memory store is a YAML file placed in `memory_stores/`.

`environments/cloud.yaml`:

```yaml
name: review-env
description: Cloud container with limited networking for review sessions.
config:
  type: cloud
  networking:
    type: limited
    allow_package_managers: true
```

`memory_stores/review-notes.yaml`:

```yaml
name: Review notes
description: Recurring issues and house-style decisions the reviewer has recorded between runs.
```